**Q: I thought a Claude Code PreToolUse hook could only let a command through or refuse it. Can it fix the command, say by stripping out a secret key, and still run it?**

It can. Return `updatedInput` inside `hookSpecificOutput`, and the tool call is rewritten instead of blocked:

```json
{
  "hookSpecificOutput": {
    "hookEventName": "PreToolUse",
    "permissionDecision": "ask",
    "updatedInput": {
      "command": "..."
    }
  }
}
```

With `permissionDecision` set to `ask`, you see the rewritten call and approve it. With `allow`, it runs without a prompt. This is how you redact a secret from a bash command while still letting the command run. Watch one catch: `updatedInput` replaces the whole input object, so echo back every field you aren't changing, or those fields are lost.